**Worked example: interpreting an agent proxy rule update**

An agent proxy rule controls matching outbound requests from a session. When it is edited, the Claude Compliance API (`GET /v1/compliance/activities`) returns a `ccr_agent_proxy_rule_updated` activity. This excerpt shows some of its fields:

```json
{
  "type": "ccr_agent_proxy_rule_updated",
  "rule_id": "apr_01HX...",
  "version": 4,
  "action": "require_approval",
  "mode": "shadow",
  "protocol": "http",
  "hosts": ["api.example.com"],
  "hosts_truncated": false,
  "methods": [],
  "path_pattern_count": 0
}
```

**Version.** The value 4 is the rule's version after this update. The number rises by one on every update, so the next edit will report 5.

**Hosts.** An update replaces everything the rule matches and does. The list is therefore the rule's set of host name patterns after the update, not the patterns that were added. Entries are canonical: lowercase, with internationalized names in their ASCII encoding. The list stops at 100 entries, and `hosts_truncated` signals a larger configured set. Here it is false, so `api.example.com` is the only pattern.

**Methods and paths.** The empty `methods` array means every HTTP method matches, which holds for rule-created activities too. `path_pattern_count` counts the path prefixes or regular expressions that narrow the rule after the update, and 0 means every path matches.

**Action, mode and protocol.** `action` is one of "allow", "deny", "require_approval" or "unspecified". `mode` tells whether the rule is enforced, only observed or switched off, using "disabled", "enforce", "shadow" or "unspecified". `protocol` is "http", "mysql", "postgres", "ssh", "tcp" or "unspecified".

Taken together, version 4 is an HTTP rule in shadow mode with the require-approval action, covering all methods and paths on one host.